**Getting Claude to report as it works**

To have a tool-using agent on Claude Platform tell the user what it is about to do, a developer can simply ask it to. For example, an agent on Claude Sonnet 5.5 that searches a codebase can be instructed to write a brief note before its tool calls. Those notes are progress updates, a beta feature, and the request for them goes in the system prompt. Each update arrives as its own `thinking` block, placed right before the `tool_use` or `server_tool_use` block that it introduces.